Claude Platform's Pricing page holds the full price list for Claude, and that list includes batch discounts as well as prompt caching rates. It lives at https://platform.claude.com/docs/en/about-claude/pricing. For Claude Opus 5, examples of such figures are the Batch API's 50% discount on input and output, a 5-minute cache write at $6.25 per million tokens, a 1-hour cache write at $10 and a cache read at $0.50. Because the price of a cache read differs by model, look up the rate for the model actually in use.